**Reading the numbers in a hill-climbing report**

A round of hill-climbing on a Claude-powered app ends with scores from a fixed eval. Four readings come up often, and each has a limit.

**"2 of 3 reps passed."** A rep is one repeated run of a prompt. Model output differs between runs, so when the rep count is above one, each case is recorded as "k of N reps passed" and not collapsed to a single pass or fail. Repetition is most valuable on a small set or when the budget has room.

**"±14 points."** For a binary pass rate, the half-width of the 95% confidence interval is roughly `1/sqrt(n·reps)`, where n is the number of test cases. Twenty-five cases at 2 reps give about ±14 points, and 50 cases at 2 reps give about ±10. Since n and reps are multiplied, raising either one narrows the interval.

**A tight spread across reps.** Check what each rep actually re-ran. If the runner built a generated artifact once and every rep reused it, the reps say nothing about how much that build varies. That variance remains no matter how high the rep count goes.

**"Directional."** This label marks an eval with no held-out cases, either because the set is small or because the metric (ranking, pairwise ordering) fragments inside a slice. The whole set was scored, reps carried the noise reduction, and a few targeted failure transcripts were read to propose changes. An improvement that holds across reps is genuine signal for the next iteration, but the figure is not one to publish.